JSON decode exceptions flood a ski resort's chatbot, written in Python, whenever Claude looks up the weather during a streamed reply. The bot parses each incoming chunk of arguments separately.

In the Claude Messages API, the arguments of a `tool_use` block stream as `content_block_delta` events of type `input_json_delta`. Each one carries a `partial_json` string that is only a fragment. A sample `get_weather` call on `claude-opus-5` starts with an empty string and then splits in the middle of a value:

```python
import json

fragments = ["", '{"location":', ' "San', " Francisc", "o,", ' CA"}']
tool_input = json.loads("".join(fragments))
# {'location': 'San Francisco, CA'}
```

The bot should collect the fragments and parse them at the block's `content_block_stop` event, or use the SDK's streaming helpers. The input of a strict tool call might instead arrive all at once at the end, and that block can stay open with no `content_block_stop`.